Monthly API credits are a plan feature marked as new on Claude's pricing page, and three plans include them. Max comes with $100/month, Ultra comes with $200/month, and Team comes with up to $500/month. The remaining four plans do not include monthly API credits: Free, Pro, Enterprise (self-serve) and Enterprise (sales-assisted) are each listed as "No".